After a merger, a courier company has two GitOps installations of different ages, one on Argo CD 3.1 and one older, and a developer must lock both to the same checked package.

Pinning the Claude Enterprise MCP tunnel chart works differently on each. Argo CD 3.1 or later can point at the `oci://` source and hold the verified digest:

```yaml
source:
  repoURL: oci://us-docker.pkg.dev/anthropic-public-registry/charts/tunnel
  path: .
  targetRevision: <chart-digest>
```

Putting a version in `targetRevision` there would deploy whichever chart the registry serves.

Releases before Argo CD 3.1 use a source with a `chart` field, and that kind of source accepts a version only, with no digest. On the older installation, the developer copies the verified chart into a registry that the company controls and that has immutable tags, then sets the exact version, so the version keeps referring to the verified copy.